An application built on the Python Agent SDK can tell people that a hard rate limit is near, or slow down after the status has become `"rejected"`, by watching for changes in rate limit status. A move from `"allowed"` to `"allowed_warning"` is one such change. The SDK reports it by emitting a message of type `RateLimitEvent`, which a message loop can pick out as this fragment does:

```python
async for message in query(prompt="Create a Python web server"):
    if isinstance(message, RateLimitEvent):
        print(message.rate_limit_info.status)
```